An engineering manager wants Claude Desktop to work from the repository, without web searches, during coding sessions. Her researchers still need the web everywhere else in the app. She also wants Claude to stop using memory outside coding sessions.

The managed configuration key `disabledBuiltinTools`, which turns off Claude's built-in tools, handles both wishes. Claude Desktop v19.9903.0 (2026-12-10) changed it so that an entry for `WebSearch` or `WebFetch` could be an object with two fields, `tool` and `surfaces`. Such an entry covers only Code, or everything except Code.

Her administrator writes an object entry whose `tool` is `WebSearch` and whose `surfaces` covers only Code. The same release let an entry `mcp__memory` turn off Claude's memory outside Code, so the administrator adds that entry to `disabledBuiltinTools` as well.